**Building full URLs for Claude Tag channel and workspace requests**

A client that manages Claude in Slack calls short paths like `/slack_channels`, `/slack_channels/{id}`, `/slack_workspaces`, and `/slack_workspaces/{id}`. All of them share one beginning, so a client can store it once and join each path to it. In the Claude Tag API, in beta and available on a Claude Enterprise plan, that shared beginning is:

```text
https://api.anthropic.com/v1/organizations/claude_tag
```

Reading one channel's settings, for instance, goes to that base followed by `/slack_channels/` and the channel's ID.